**Q: MCP Inspector load test: `throughput` vs `okThroughput`?**

`throughput` is every completed call per second, whether the call succeeded or failed. `okThroughput` is the successful calls per second only. On a healthy run the two are close. For example, a run with 41210 `requests`, 41187 of them `ok`, reports:

```json
"throughput": 1373.12,
"okThroughput": 1372.35
```

A wide gap between them means that many completed calls were failures, so read `okThroughput` when you want to know how much useful work the server delivered. A server that fails calls quickly can still show a high `throughput`.